**Q: Can't find the flag for passing the environment key to cma-dispatcher. What's it called?**

There is no flag for it. `cma-dispatcher`, which serves a Claude Managed Agents environment on Kubernetes, requires three settings that exist only as environment variables: `ANTHROPIC_ENVIRONMENT_KEY` (the environment key), `ANTHROPIC_ENVIRONMENT_ID` (the environment the dispatcher serves) and `ANTHROPIC_BASE_URL` (`https://api.anthropic.com` or a custom API base URL). Configuration as a whole comes from the environment, supplied as one Kubernetes Secret, plus flags. Every configuration flag takes its default from the `CMA_DISPATCHER_*` variable of the same name, so a chart can set either. For example, `-warm-pool` defaults to the value of `CMA_DISPATCHER_WARM_POOL`.